**Q: What does the vendor-agreement-review skill in claude-for-legal actually do?**

It reviews a vendor's inbound agreement against the playbook your own legal team uses. The skill lives at `commercial-legal/skills/vendor-agreement-review/SKILL.md` and belongs to the commercial-legal plugin, also called the Commercial Counsel plugin, in Anthropic's GitHub repository anthropics/claude-for-legal. Its description lists four jobs: flag the terms that deviate from the playbook, assess the risk, generate specific redline language (proposed edits to the contract text), and route the matter to the right approver. As with everything the plugin produces, the result is a draft for attorney review rather than a legal conclusion.